An IT administrator, Helen, has been asked to prepare a place where the product team can let Claude click through their web app. Someone suggested using a spare login on her own laptop, and she wants to know what a proper arrangement looks like.

The team needs computer use, the feature that lets Claude control a desktop environment, and it runs in an isolated environment for security. A typical setup involves:

- a Docker container running a desktop environment
- a browser instance that Claude can control
- a chat interface for giving Claude instructions
- complete isolation from the main system

With this arrangement, a team member types instructions in the chat interface, and Claude operates the browser on the container's desktop. Helen's laptop and its contents stay separate from everything Claude touches.